The `slack` attribute of `anthropic_beta_claude_tag_slack_channel`, the Anthropic Terraform provider's resource for a Slack channel set up for Claude Tag, carries Slack's own identifiers and requires two strings. `channel_id` is Slack's identifier for the channel and starts with `C` or `G`. `workspace_id` is Slack's identifier for the workspace the channel is in and starts with `T`. The organization must own that workspace.

```terraform
slack = {
  channel_id   = "C0456EFGH"
  workspace_id = "T0123ABCD"
}
```